**Testing the parts of a Zoom Scribe integration one by one**

Before debugging a Zoom Scribe integration in depth, a developer can test its pieces separately. Webhook signatures should verify against the configured secret, and a batch submission should come back as `201` carrying a `job_id`. Sending a known small file to `POST /aiservices/scribe/transcribe` should succeed, and generating a JWT should work on the local machine. The Scribe 5-Minute Preflight Runbook in the Zoom plugin for Claude lists these tests as its quick probes.